Turning a raw dump of vulnerability findings into a short, ranked, owned list takes three operations: verifying every finding by multiple votes, removing duplicates across scan runs, and reordering what is left according to derived exploitability. One tool covers all three, spanning both the verification step and the triage step of the find-and-fix loop. It is the triage skill, found in the companion repo for "Using LLMs to secure source code," which Anthropic published in May 2026.